In the design notes for a wedding-speech helper, one line describes the call that sizes a draft before it goes to Claude: "zero data retention: yes." The developer reviewing the notes wonders whether that one word is the whole story.

It is not. The call is token counting on the Claude API, the `/v1/messages/count_tokens` endpoint, which reports how many input tokens a message contains before the request is sent. Its zero data retention status is Eligible with a condition attached: restrictions apply to Covered Models. An accurate note reads "Eligible (restrictions apply to Covered Models)."

Because each counting request names a `model`, such as `claude-opus-5-6`, the developer should check whether the model being passed is a Covered Model and what the restrictions are, instead of assuming the status is unconditional. The same endpoint's HIPAA status is simply Eligible.